# A conversation with a new teammate about EFS on Amazon Bedrock

Nadia joined a team that calls Claude through Amazon Bedrock and was asked to turn on Enterprise Frontier Safeguards (EFS). She brought her first questions to Tom, who had done the setup before.

**Nadia:** I searched the Claude Console for a way to enable EFS on our Bedrock traffic and found nothing.

**Tom:** It isn't there. On Bedrock, AWS handles both parts: getting access and doing the setup. Work from AWS's guide at https://docs.aws.amazon.com/bedrock/latest/userguide/anthropic-efs-enterprise-data-controls.html.

**Nadia:** Then can I treat Anthropic's EFS guide as a description of how ours will behave?

**Tom:** Not completely. EFS on Bedrock is in beta, and while that lasts, some controls and the data retention on Bedrock can differ from what Anthropic's guide says. Ask AWS for the details.

**Nadia:** In our second account, Bedrock already lists EFS as `enabled`. Is that one finished?

**Tom:** The status doesn't settle it. EFS becomes live only when we connect our own Amazon S3 bucket, and Bedrock can show `enabled` before that has happened. Find out whether a bucket of ours is connected before you report it as done.

**Nadia:** One more. The product group is thinking about making EFS available to the companies that buy from us. Do they use the same instructions?

**Tom:** No. Offering EFS to your own customers has separate instructions, titled "Offer Enterprise Frontier Safeguards on Amazon Bedrock." They follow those in place of the Bedrock setup page, which is about using EFS ourselves.